The `anthropic_beta_environment` data source in the Anthropic Terraform provider (public beta) exposes nine top-level read-only attributes describing an environment. Seven are Strings, `metadata` is a Map of String, and `config` is a nested Attributes block.

```text
archived_at  (String)
config       (Attributes)
created_at   (String)
description  (String)
id           (String)
metadata     (Map of String)
name         (String)
scope        (String)
updated_at   (String)
```

These are values returned for the environment identified by the required `environment_id` argument, and a configuration cannot set them.